**`race.jsonl` (Claude Cookbooks latency optimization results)**

`race.jsonl`, in the `latency_optimization/results` folder of anthropics/claude-cookbooks, records the final run behind the "Putting it all together" section of the latency optimization notebook. The run used 9 shortlisted model settings: Haiku 5.5 and Sonnet 5.5 at every effort, and Opus 5.5 with fast mode at every effort. Each of the nine was run with prefetch and bigger pages on or off.